**When revising a skill description stops helping**

Flat results over repeated rewrites of an Agent Skill's `description` are a reason to inspect the test prompts themselves. Queries that are too easy, too hard, or poorly labeled as should-trigger or should-not-trigger may be the real problem, rather than the wording of the description. As a guide to how long to continue, five passes through the description optimization loop of evaluating, finding failures and revising are usually enough.